**Writing a config check before deploy. I need the exact model IDs covered by service tiers, and whether the feature is beta.**

It is not beta. Service tiers (Priority Tier, Standard and Batch) have stable status on the Claude API, although they are also marked legacy. Seven model IDs are supported:

- `claude-fable-5` (Claude Fable 5)
- `claude-opus-4-8` (Claude Opus 4.8)
- `claude-opus-4-7` (Claude Opus 4.7)
- `claude-opus-4-6` (Claude Opus 4.6)
- `claude-opus-4-5-20251101` (Claude Opus 4.5)
- `claude-sonnet-4-6` (Claude Sonnet 4.6)
- `claude-haiku-4-5-20251001` (Claude Haiku 4.5)

Two of them, Opus 4.5 and Haiku 4.5, carry a date suffix, so copy those carefully. A listed model alone doesn't give you Priority Tier: that needs an existing capacity commitment, which is tied to a specific model version and is no longer sold.